Not sure which of your organizations and workspaces record Anthropic personnel access to covered data? Ask your Anthropic account team. The question matters for companies offering the beta Enterprise Frontier Safeguards to customers through Claude Models on Google Cloud (Anthropic managed), Claude Platform on AWS or Claude Platform, because the organization carrying customer traffic, and no other, is subject to a different set of Access Transparency rules.